**Questions and answers: data handling and beta status for interleaved thinking**

*What is the feature?*
Interleaved thinking on Claude Platform is thinking that takes place between tool calls. Once a tool returns, Claude can reason about the result and then call another tool or answer.

*Is it eligible for zero data retention?*
Yes. Interleaved thinking is eligible for zero data retention, with one qualification: restrictions apply to Covered Models.

*What is its HIPAA status?*
Eligible. The note about Covered Models is attached to the zero data retention status, while the HIPAA status is stated simply as eligible.

*Which endpoint do these statuses cover?*
The applicable endpoint for both zero data retention and HIPAA eligibility is `/v1/messages`.

*What does a beta header do, and does this feature have one?*
Beta headers let you use experimental features and new model capabilities ahead of their arrival in the standard API. Interleaved thinking has one, `interleaved-thinking-2025-05-14`, which applies to the Messages API.

*Does every request need that header?*
No. Only two models are listed as requiring it: Claude Haiku 4.5 and Claude Opus 4.5. Those two also need extended thinking, which is deprecated, before they will think between tool calls. Where a platform gives a model the status Available, as the Claude API does for Claude Opus 5.5, interleaved thinking is on by default in the Messages API as part of adaptive thinking.